Document creation inside an enterprise content platform is the subject of an Anthropic customer case study for the Claude Platform. The company in question connects enterprise content to AI securely so that organizations can handle files and automate their business processes. It is Box, a large North American software firm, and the case study reports that the company's agent, the Box Agent, came to support creating documents by way of Anthropic's Skills API.